Mei has fifteen minutes before a demo and wants to retest her documentation chatbot after changing how it looks up passages. She is unsure which check fits in that time.

The Claude Cookbook guide on retrieval augmented generation (July 2, 2024) separates two Python evaluations. Retrieval evaluation scores the documents that were fetched, and end-to-end evaluation generates an answer and has a judge model grade it. In the recorded Level 2 (Summary Indexing) run, with Claude 3 Haiku generating and Claude 3.5 Sonnet judging, retrieval evaluation of 100 questions took about 6 seconds, around 16 items per second. End-to-end evaluation took roughly 4.5 to 5.5 seconds per question, an estimated 7 to 9 minutes in total.

End-to-end is by far the slower step, so Mei can run retrieval first. The guide also warns that full evaluations may hit rate limits depending on usage tier, and suggests skipping the full end-to-end evaluation to conserve tokens.